The encoding rules of SEP-2243, the Model Context Protocol (MCP) proposal for Streamable HTTP headers (created 2026-02-04, Final), define how a client prepares a tool argument for an `Mcp-Param-{Name}` header. Clients MUST apply them in this order:

1. Type conversion turns the value into a string.
2. The whitespace check applies Base64 if the string starts or ends with a space or tab.
3. ASCII validation (0x20-0x7E) applies Base64 if non-ASCII characters are present.
4. The control character check applies Base64 if any character is in 0x00-0x1F or is 0x7F.

The current MCP specification is authoritative for changes made after the SEP was finalized.